**Who can send Claude for M365 telemetry to their own endpoint**

A cloud engineer at an insurance broker has connected the company's Office add-ins to Claude through Amazon Bedrock. He wants a record of add-in activity on servers his team runs, but assumes that only customers with a Claude Enterprise plan get this, and has started sketching a logging proxy.

His deployment already qualifies. Claude for Excel, PowerPoint, Word and Outlook (together, Claude for M365) can send audit telemetry to a custom OpenTelemetry collector, meaning a collector the organization operates itself. Two groups have this capability:

* Claude Enterprise organizations.
* Direct-provider deployments on Amazon Bedrock, Google Cloud Vertex AI, Microsoft Foundry, or an LLM gateway.

Because Bedrock is on that list, he can configure a collector, and the add-in then sends trace data for every user turn.